Label leakage, in the eval-audit-and-sweep skill from Anthropic's `anthropics/cwc-workshops` repository, means that an eval task's expected answer, or a near-paraphrase of it, appears somewhere the model can see. The skill has Claude check the prompt, the few-shot examples, the system message, tool descriptions and files that the agent can read. Its audit guide notes that leakage is especially common in few-shot setups assembled by copy-pasting from the golden set.